Five minutes of waiting on an idle session is written three ways for the SDK's `EnvironmentWorker` in self-hosted Claude Managed Agents (beta): `300` in Python, `300_000` in TypeScript and `anthropic.Ptr(5 * time.Minute)` in Go. Switching the limit off is `None`, `0` and `new(time.Duration)` in the same order. Without a setting, the worker gives the session up after 60 seconds, not counting time spent idle with a `requires_action` stop reason. The option is `max_idle`, `maxIdleMs` or `MaxIdle`; on the `ant` CLI worker, the equivalent is `--max-idle`.